Two colleagues at a mobile game studio reach their design files differently. Marek keeps Figma's installed application open on his laptop all day, while Leila relies on Figma's hosted service. Before they hook their coding assistant up to the designs, they want to know whether one of them has to switch.

Neither does. The Figma plugin for Claude Code, which connects Claude Code directly to Figma design files, works with both Figma's cloud server and the Figma desktop app. Its listing in the Claude plugin marketplace states this plainly. Marek can use the plugin with the desktop app, and Leila can use it with the cloud server. The way of working that the listing describes is to share a Figma URL and ask Claude to implement the design.